A student has just paired up online with a stranger for a short building competition and wonders how two people who have never worked together can avoid chaos. The builders of ARIA, a factory-monitoring system that won Best Use of Claude Managed Agents at the Built with Opus 4.7 Claude Code hackathon, met in the hackathon's teammate-finding Discord channel. Idriss Benguezzou is a French industrial-software engineer with a Master's in data/AI, and Adam Hnaien is a self-taught engineering student. They spent all of the second day planning on a GitHub Project board, scoping every milestone, issue and acceptance criterion before writing the first line of code. "One day of planning let us spend the rest of the week executing, not improvising," Adam says.